Lucía, a backend developer, has just photographed her national identity card and taken a selfie because Claude asked her to confirm who she is. Out of professional habit she asks where the two images now live and whether Anthropic keeps a copy.

In identity verification on Claude, the ID and selfie are collected and held by Persona, Anthropic's verification partner, and not on Anthropic's systems. All data that passes through and to Persona is encrypted both in transit and at rest.

Anthropic is still able to look at the records. It can access verification records through Persona's platform when there is a need, and reviewing an appeal is one example. Even then, Anthropic does not copy or store the images itself, so Lucía's card photo and selfie stay with Persona.